**Am I right that recording and chat are feature controllers in the Zoom Meeting SDK Electron wrapper, the same as audio and video?**

Yes. Feature controllers are one of the core layers of the Electron wrapper, and the architecture guide in the partner-built Zoom plugin (in Anthropic's knowledge-work-plugins repository) groups recording and chat there alongside audio and video. Its list of feature controllers is audio, video, participants, recording, share and chat, and it ends with "etc.", so these are examples and not a complete inventory. Settings are listed separately, as a layer of their own made up of a settings service and controllers.